"Our clients do the applying, so why is there paperwork for us?" asks the developer of a brewery production-planning app built on the Claude API. He also worries that the whole rollout is frozen until Anthropic answers.

When end customers, the vendor's own clients, apply to Anthropic for zero data retention (ZDR) on Covered Models, the vendor's company needs an approval of its own: Anthropic must approve it for Enterprise Frontier Safeguards. A company without that approval applies for it. Approval is the whole requirement, so the developer doesn't have to set Enterprise Frontier Safeguards up. Work can also continue while he waits, because an admin can accept the Platform Zero Data Retention terms in the Verification Portal before approval comes through. Traffic still has to be split into a ZDR workspace and a 30-day-retention workspace before acceptance, unless the app uses only a model that has a later date from Anthropic.